Several factors can influence TTFT (time to first token), the time between a language model receiving a prompt and generating the first token of its output. They include the size of the model, the capabilities of the hardware, the conditions on the network, and how complex the prompt is. TTFT is a general metric, so these factors are relevant to Claude as well as to other language models.